# Briefing for administrators: organization controls in Claude Code 2.1.285

Claude Code is Anthropic's agentic coding tool for the terminal and IDE. Version 2.1.285 contained four items that affect people who administer it for an organization.

**Provider restrictions.** A new managed setting, `allowedProviders`, limits which API providers a machine may use. The providers it covers are the Anthropic API, a custom endpoint, Bedrock, Mantle, Vertex AI, Foundry, Claude Platform on AWS, and a Cloud gateway.

**WebFetch.** The release added the `CLAUDE_CODE_DISABLE_WEB_FETCH` environment variable, which turns the WebFetch tool off. A separate change covered the case where the organization policy could not be loaded at startup. Team and Enterprise sessions now withhold WebFetch until that policy loads, and so do sessions whose sign-in plan Claude Code can't determine.

**Reviews under `disableWorkflows`.** Code Review's pull request reviews and the `/ultrareview` command were changed to run even when `disableWorkflows` is on. One exception applies: they do not run when the machine performing the review has the setting from its own administrator, through MDM or the managed-settings file.

**Removing a default model on Bedrock or Vertex AI.** When an admin takes away access to the default model, sessions on these two providers switch to an older available model of the same tier instead of failing. Session titles and summaries fall back along with the session. The model checks that run at start-up on Bedrock and Vertex also changed: models that the account cannot use are remembered for up to a day, where earlier versions re-checked them on every launch.